A recipe that turns a written content policy into rules a program can enforce needs a written policy to start from. For user-generated content, the content moderation recipe in Anthropic's claude-cookbooks repository on GitHub supplies one as example data: a plain-English "Community Content Policy" for a sample company named Northwind Media. Its clauses should not be read as Anthropic's own rules or as those of a real business. The policy is stored at `capabilities/content_moderation/data/ugc/policies.md`.